**Update Session Resource: header parameters?**

*Writing a thin HTTP wrapper. Need names and types.*

The Claude API's Update Session Resource endpoint (`POST /v1/sessions/{session_id}/resources/{resource_id}`, in the Managed Agents beta) defines three header parameters, and each is marked optional:

- `anthropic-version`, a string.
- `anthropic-beta`, an array of `AnthropicBeta` values.
- `anthropic-workspace-id`, a string.

Model `anthropic-beta` as a list in your wrapper, since it is the only one of the three typed as an array. Although it is marked optional, Anthropic's example requests all send it with `managed-agents-2026-04-01`, alongside `anthropic-version: 2026-10-21`. The `anthropic-workspace-id` header shows up in the example for Claude Platform on AWS. Authentication is supplied in addition to these three headers.